`client.messages.create` is the Python SDK call that Anthropic's content moderation examples use to send a request to the Claude API. The model is `claude-haiku-4-5-20251001`, a Haiku model picked for lower costs, and `max_tokens` is 200. The variable `assessment_prompt` holds the full prompt, with the instructions, the message to check and the unsafe categories, and it is sent as one user message.

```python
client = anthropic.Anthropic()

response = client.messages.create(
    model="claude-haiku-4-5-20251001",
    max_tokens=200,
    messages=[{"role": "user", "content": assessment_prompt}],
)
```